**My service account already belongs to the default workspace, so I figured I could just update its role there. Is that right?**

Only if the membership is explicit. A service account can have an implicit membership in the default workspace, as opposed to an explicit one created by adding the account to the workspace. The Claude API's beta Update Service Account Workspace Member endpoint, `POST /v1/organizations/workspaces/{workspace_id}/service_accounts/{service_account_id}`, changes explicit memberships and cannot be used on the implicit one.

To give the service account a role in place of that implicit default-workspace membership, add it to the workspace explicitly:

```
POST /workspaces/{workspace_id}/service_accounts
```

The membership object returned by the update endpoint has an `implicit` field, shown as a boolean in the example response.